**Q: Which Claude for Legal agents draft board paperwork and deal disclosure schedules?**

Look in the `corporate-legal` plugin of Anthropic's Claude for Legal repository. The Board Consent Drafter drafts unanimous written consents in house format, with precedent search. The Material Contracts Schedule Builder builds the disclosure schedule from diligence findings, measured against the purchase-agreement threshold.

```
/corporate-legal:written-consent
/corporate-legal:material-contract-schedule
```

Run the first command for a consent and the second for the schedule. The commands are named after the documents they produce rather than after the agents. Neither document is final on delivery: Anthropic states that every output from these plugins is a draft for attorney review and not a substitute for a lawyer.